MCP (Model Context Protocol) prompts bridge the gap between predefined functionality and dynamic user needs. Each prompt is a set of user and assistant messages defined on an MCP server, which gives Claude a structured starting point for a complex task. Parameterization keeps the prompt flexible: a document formatting prompt can accept a `doc_id` argument, and the value that the user provides is interpolated into the messages.